A sports-trivia app generates questions from the model's own memory, and the developer wants to include events from August and September 2026. He needs to know which Claude models are likely to have dependable knowledge of those months.

The figure to check is the reliable knowledge cutoff, which is the date through which a model's knowledge is most extensive and reliable. For Claude Opus 5.6 and Claude Sonnet 5.6 it is October 2026. For Claude Fable 5.2 and Claude Haiku 5.5 it is June 2026.

Late-summer 2026 events fall inside the cutoff of Opus 5.6 and Sonnet 5.6 and after the cutoff of Fable 5.2 and Haiku 5.5. A higher price doesn't imply a later date: Fable 5.2 costs more than Opus 5.6 yet has the earlier cutoff. With either June 2026 model, he should put the match results in the prompt.